When several agents work in one Claude Managed Agents multiagent session, a beta capability, the stored credentials are not confined to a single thread. All threads are covered. The condition for a given agent to authenticate with them is that its own definition declares the MCP server that the credential matches. These session-wide secrets are vault credentials: entries in a vault, the per-user credential store whose ID goes into the `vault_ids` parameter at session creation.